**Claude's tool arguments feel slow to show up when I stream. Is there a feature that gets them to me sooner?**

Look at fine-grained tool streaming. It streams tool input JSON without server-side buffering, which lowers latency. Tool input is the JSON that Claude generates as the arguments for a tool call, and this feature sends it without the server holding it in a buffer.

It fits applications that stream Messages API responses with tools and care about how soon the input reaches them. For error handling, remember that a tool use block cannot be partially recovered if the stream is interrupted.